**Reviewing a teammate's PHP audit job: it sends each workspace's `slws_` ID to Claude Tag's List Slack Channels. Should I approve?**

Request a change. List Slack Channels in the Claude Tag API (beta, Claude Enterprise organizations only) expects Slack's own ID for the workspace, a value like `T01ABCD2EFG`, and not the `slws_` ID that the Claude Tag API assigns. Each workspace returned by List Slack Workspaces carries Slack's ID in `slack.workspace_id`. In the PHP SDK that field is `slack.workspaceID`. The Java SDK spells it `slack.workspaceId`, and the C# and Go SDKs spell it `Slack.WorkspaceID`. The job should still keep the `slws_` ID, which is needed later to match a Bundle's workspace targets.